**The `Anthropic\Aws` namespace versus `Anthropic\Bedrock`**

`Anthropic\Aws` is where the Anthropic PHP SDK keeps its client for Claude Platform on AWS, `Anthropic\Aws\Client`. That client is in beta and requires the package `aws/aws-sdk-php` as a soft dependency. It is a different integration from Amazon Bedrock, whose classes sit under `Anthropic\Bedrock` and are not the ones to use for Claude Platform on AWS.

```php
// $workspaceId holds your workspace ID
$client = new Anthropic\Aws\Client(workspaceId: $workspaceId);
```